# Decision guide: does this task belong to the integration-management skill?

The integration-management skill in Anthropic's corporate-legal plugin (claude-for-legal repository) is a tracker for the legal workstream after an acquisition closes. It states five limits on its own role, and each one points the task to someone else.

**You want the IT, HR, finance or real estate integration run.** The business function keeps ownership. The skill follows only legal's touchpoints in those workstreams and flags when legal input is needed.

**You need a consent request letter or a novation agreement.** The skill does not draft either. It says those documents come from the written-consent skill or from outside counsel.

**A counterparty refused consent, or a deadline passed, and you want to know the consequences.** The skill flags the situation and stops there. It gives no advice on indemnification claims or on breach of the purchase agreement, and it leaves the legal analysis of consequences to the attorney.

**You want to know how the earn-out is performing.** That is not tracked. Earn-out milestones and payment dates sit in the tracker as reference dates, with the owner set to finance. In the skill's words, "The business drives the numbers."

**You want a status report based on a fresh reading of the contracts.** The skill does not read contracts in real time during status reporting. At report time it reads the tracker, so the status shown for a contract is whatever the attorney has entered there.